A developer at a language-tutoring company is building a phone app in React Native. She wants students and tutors to talk over video inside screens her team designs, and she would like guidance she can use while working with Claude.

The `zoom-video-sdk-react-native` skill covers this case. It belongs to the partner-built Zoom plugin in the anthropics/knowledge-work-plugins GitHub repository, at `partner-built/zoom-plugin/skills/video-sdk/react-native/SKILL.md`. The skill is meant for React Native apps that need fully custom mobile video session experiences built on Zoom Video SDK. Its description names four ingredients: the `@zoom/react-native-videosdk` package, event listeners, helper-based APIs and backend JWT token flows.

The plugin's README says to install the plugin directory as a local Claude plugin. From there, the skill's "Start Here" list runs through `SKILL.md`, the Lifecycle Workflow, the SDK Architecture Pattern and the Setup Guide.